**One retry design across several clouds**

A logistics software vendor serves claude-sonnet-5-6 through whichever cloud each customer already uses. The team wants refused requests retried on another model with credit for the first attempt, and needs to know where that works.

Fallback credit lets a refusal carry a token that a retry on a fallback model redeems. It is in beta on the Claude API, Amazon Bedrock (including bedrock-runtime), Claude Platform on AWS, Claude Models on Google Cloud (both Anthropic managed and Google managed) and Microsoft Foundry. The beta header is `fallback-credit-2026-07-01`.

Two deployments differ in what the token is tied to. Amazon Bedrock and Claude Models on Google Cloud (Google managed) have no workspaces, so the token is bound to your caller identity. There, the vendor's retry worker should send the retry under the same caller identity that made the refused request.